Marcus, a part-time bookkeeper for a print shop, wants every line item for the month in one list and can't find a single pull in Xero that returns it. Xero has no single monthly transaction-register read. The month-end-prep skill in Anthropic's Small Business plugin therefore has Claude build the register for the close from three parts, each pulled separately:

- Bills: `get_bills` with `include_line_items=true`, holding supplier invoices, paid and unpaid.
- Invoices: `get_invoices` with `include_line_items=true`, holding customer invoices, paid and unpaid.
- Bank queue: `get_bank_account_transactions`, holding bank-feed lines, reconciled and unreconciled.

Together these three reads are what "every line item" means for a Xero close. Bills and invoices supply the coded detail, and the bank queue shows what has been matched and what has not.